Infrastructure engineer Bea normally runs agent sandboxes on her own machines, and a colleague complains that the procedures checked into their GitHub repository never reach the agent there. That is expected. Claude Managed Agents discovers repository skills (the `SKILL.md` directories under a repo's root `.claude/skills/`) only on Anthropic-hosted environments, because self-hosted sandboxes don't clone GitHub repositories.

Bea creates an Anthropic-hosted environment with the Python SDK by setting the config type to `anthropic_cloud`:

```python
import anthropic

client = anthropic.Anthropic()
env = client.beta.environments.create(
    name="repo-skills-demo",
    config={"type": "anthropic_cloud", "networking": {"type": "unrestricted"}},
    betas=["managed-agents-2026-04-01"],
)
```

Her colleague then passes `env.id` as `environment_id` when creating a session and adds a `github_repository` resource. The repository's skills are found at session start.